**Must the loop total be larger than the per-request cap?**

No. A developer might expect that the tokens allowed for a whole agent task have to exceed the tokens allowed for one response, or the reverse, but the Claude Messages API imposes no such relationship. One number is enforced and applies to each request separately; that is `max_tokens`. The other is advisory and covers the entire agentic loop, however many requests it takes; that is `task_budget`, a beta feature that needs the `task-budgets-2026-03-13` header and a supported model such as Claude Sonnet 5.6. The two are orthogonal, so each can be chosen for its own purpose.